**I'm brand new to building skills and have been poking around Anthropic's skill-creator plugin. I think `grader.md` is the file about checking whether a test output passes its assertions. Did I get that right?**

Yes. In the skill-creator skill, found in Anthropic's claude-plugins-official GitHub repository, `agents/grader.md` is described as "How to evaluate assertions against outputs". It is one of three instruction files for specialized subagents in the `agents/` directory, and the skill tells Claude to read it when it needs to spawn the subagent that does this grading. The other two files cover different work: `agents/comparator.md` handles blind A/B comparison between two outputs, and `agents/analyzer.md` handles the analysis of why one version beat another.